Up to 20 web pages can be requested in one call with the Lyrenth plugin for Claude. Errors are isolated per URL, so if one address in the batch fails, the others are not blocked. The tool that handles these batches is `read_urls`. When only one page is needed, Lyrenth has a separate tool with a nearly identical name, `read_url`.